What should a poller do when page three of five keeps erroring? A developer at an event-catering software company has it retry forever, which blocks later runs of the job that collects security sign-offs from the company's Claude organization.

For scheduled reads of Security posture activities from the Compliance API Activity Feed, the answer is to give up on that run. Apply the retries from the Compliance API error-handling guidance, and if the request still fails, end the run. No resume point is needed: the next run reads its entire 4-hour look-back window again, and deduplication on `id` discards whatever the failed run had already stored.

Longer outages are covered by a second schedule. If runs fail or stop for more than 4 hours, the missed activities fall outside the short window, and the next daily re-read, which looks back 15 days, reads them.